**Comparing a new run with the old one on equal terms**

A fresh run of the Tamberwick Home support desk uses nineteen eval tasks, while the recorded run of 2026-10-08 was scored on twelve. To line the two up on t01 to t12, leave out the later tasks, which carry the `break-check` tag. In the single-agent-loop-kit (`anthropics/single-agent-loop-kit`) this is done by passing the following option to `compare.py`:

```bash
--skip-tag break-check
```